The agent loop, tool use and thinking each get a lesson of their own in Claude Platform 101, a Claude Academy course. A learner finds the loop in "The agent loop explained", tools in "What is tool use?" and thinking in "What is thinking?". The course collects these three lessons under one heading, "Teaching your agent".